Fifteen minutes is the stated length of the setup that connects a business owner's first two tools and demonstrates value through one real run. In that time Claude also learns about the business and captures its brand, which is why later reports all appear in the company's own colors. The phrase that launches it is "get me started", said after installing Anthropic's Small Business plugin.